A tool call appearing in Claude's message isn't enough reason to run it. On models later than Claude 5.5, a turn whose output missed its schema can end with `schema_enforcement_failed`, and the beta SDK tool runner normally skips that turn's calls. Your own code should run a call only after seeing the stop reason `tool_use`. The rule also covers one runner method that executes a failed turn's calls anyway: `generateToolResponse()` in TypeScript, `generate_tool_call_response()` in Python.